Fatima runs a tea company, and her content plan has eight rows that each need artwork. Before starting, she asks how long generation will take. The canva-creator skill in Anthropic's small-business plugin has a pre-flight budget formula for Canva work, where a candidate is one design option for a row:

```
total_designs = (Canva-bound rows) × (candidates per row, default 3)
total_api_calls ≈ total_designs × 5
generation_time ≈ (total_designs / 12) minutes
```

Her eight rows give 24 designs, about 120 API calls and about 2 minutes.

The divisor of 12 matches the recommended pacing used by the skill's Stage 3: 3 candidates per row, one row at a time, with a 30-second gap between rows. The skill's Canva API reference puts that pace at 12 designs per minute, against Canva's hard limit of 100 requests per minute per token.